**Side by side: CMEK on Claude Platform and on Claude Enterprise**

A company that builds on Claude Platform and also subscribes to Claude Enterprise will meet customer-managed encryption keys (CMEK) twice. In both products, Anthropic encrypts certain data at rest with a key that the customer created and controls. The details differ enough that one plan can't simply be copied to the other.

**What they share.** Either product works with a key held in AWS KMS, in Google Cloud KMS, or in Azure Key Vault.

**Who sets it up.** Claude Platform requires an Organization Admin. Claude Enterprise requires an Owner or the Primary Owner.

**What is stated for Claude Platform in particular.** A Claude Platform workspace with a key must retain data. Claude Platform also lets you add an encryption key and attach it through the Admin API.

**What the key encrypts.** Don't assume that your key covers everything stored. Some data can stay under Anthropic's key, and the split follows the product. A list of covered data drawn up for Claude Platform therefore doesn't describe Claude Enterprise, and the reverse is equally true.

**Which features are affected.** CMEK can switch some features off and alter others. This set is also specific to the product. On Claude Enterprise it is worth checking what users will notice, and on Claude Platform it is worth looking up each feature and each kind of data that your application depends on.

One naming caution applies. Claude Platform on AWS is listed separately from Claude Platform for CMEK, with its own role and setup page, so this comparison isn't a guide to it.